**My manager wants a monthly cost number and a schedule for leaving Google Cloud. Which parts of the Migration to AWS plugin produce those?**

Look at the last two of the plugin's five phases. In Migration to AWS, listed in the Claude plugin marketplace on claude.com, the Estimate phase projects monthly AWS costs and includes ROI (return on investment) analysis. The Execute phase follows it and creates an implementation timeline together with a risk register. So the monthly figure comes from Estimate and the schedule comes from Execute. The listing notes that AWS pricing is based on current published pricing and may vary over time, which applies to the cost projection.